**Q: Thin research results during a vendor agreement review in claude-for-legal: what choices do I get?**

The vendor-agreement-review skill in Anthropic's claude-for-legal repository has Claude first state how many results came back and from which tool, using the form "The search returned [N] results from [tool]. Coverage appears thin for [rule / jurisdiction]." It then offers four options:

1. Broaden the search query.
2. Try a different research tool.
3. Search the web, with results tagged `[web search — verify]` that should be checked against a primary source before anyone relies on them.
4. Flag the point as unverified and stop.

The message ends by asking "Which would you like?"